**Browser calls where Claude reads only the state block**

For some successful calls in the browser toolset (beta, Anthropic Python and TypeScript SDKs), the whole result Claude reads is the `browser_state` block built from your driver's state report. These are the calls that manage tabs. Closing a tab with `close_tab` returns no value from the driver. Listing tabs with `list_tabs` returns a list of tab entries. Opening a tab with `new_tab` or changing to another with `switch_tab` returns a single tab entry.